Seven integration types enhance the Finance & Accounting plugin that Anthropic publishes. Four concern financial data and analysis tools: `erp-accounting`, `data-warehouse`, `spreadsheets` and `analytics-bi`. Storage for policies, memos and support is labeled `documents`. Sending reports and requesting approvals falls under `email`, while team communication about close status updates and questions falls under `chat`. The plugin names all seven in the `recommendedCategories` field of its `.mcp.json` configuration file.